**Minimal key scope in Managed Agents vaults**

A vault is the credential store of Claude Managed Agents (beta), and a key kept there should be scoped minimally. The agent can do anything the key allows. When a key carries broader permissions than the task needs, the blast radius grows, meaning that more can be affected if the agent behaves unexpectedly. Store a key whose permissions match the job the agent was given.